**I've been treating `pause_turn` as "Claude is waiting for me to run my function." My handler never fires, though. Am I misreading it?**

Yes, those are two different stop reasons in the Claude Messages API. When Claude stops to call a client tool, meaning one that your own code executes, `stop_reason` is `tool_use`. It is never `pause_turn` in that situation. The `pause_turn` value belongs to server tools such as web search: it appears when the API's server-side loop reaches its iteration limit, which defaults to 10 per request. Move your function-running logic to a `tool_use` branch. If your agent loop also uses server tools, keep a separate `pause_turn` branch that continues the paused turn, because any such loop should handle that value.